Halfway through a form, a developer at a bicycle retailer realizes he doesn't know when the company was registered or who owns most of it. He is applying for zero data retention or Enterprise Frontier Safeguards (in beta) from the link of a vendor whose inventory chatbot uses Claude. The form is in the Verification Portal, Anthropic's application site, and most answers come from other teams, so asking early helps. Legal supplies the legal name and addresses, the registration country, number, and date, and the majority owner with any record of ownership. Finance supplies at least one publicly available figure with its source: revenue, valuation, funding raised, or number of employees. The developer himself provides a government ID and a selfie if he hasn't yet verified his identity in the portal.